**Per-task call cap: blunt alone, better with a warning**

A per-task call cap is a ceiling, enforced by application code, on how many model calls a Claude agent loop may make for one task. It is a crude stop for a loop that never finishes, and the model cannot see it. The fix is a last-call message: on the turn before the cap, the application tells the model that its next call is its last, so the model writes an answer instead of being cut off.